Any permission held by your process is also available to the tools an agent runs inside your own sandbox. A broadly privileged user or an unneeded mounted directory therefore widens what one tool call can touch. Developers who self-host sandboxes for Claude Managed Agents, a beta feature, should give the process user the least privilege that works and leave out mounts the tools don't need. Doing so limits the tool-execution blast radius.